**Why a second repository's deny rule is ignored**

A deny rule committed to one repository may not apply when a Claude Code self-hosted environment (public beta, Team and Enterprise) runs a session with multiple repositories. Hooks and `env` values from that same file are skipped as well. The cause, for sessions that aren't project threads, is that project settings come only from the session's starting directory. No more than one checkout can match that location, which means that one `.claude/settings.json` at most counts as the session's project settings.